A commodity buyer included a tidy pricing layout in her last request, and half the suppliers ignored it and sent their own quote sheets. She spent the evening reworking them and wants the next round to go differently.

The Claude for Manufacturing plugin's supplier-quote-request skill gives the diagnosis in its bid-comparability reference: "A required format that carries no consequence is a suggestion." It says the request should state plainly that a bid returned in a different shape will be sent back for restatement, meaning the supplier redoes it in the required format, rather than normalised on the buyer's side.

According to the reference, most suppliers comply immediately, because the request is reasonable and the alternative costs them time too. The buyer's change is one plain sentence in the request announcing that consequence.